**Too many steps between a bug report and a checked fix**

The lead maintainer of an internal payments service watches reports pile up. Each one has to be sorted, then fixed, then reviewed, then confirmed to work, and her small team handles every step by hand.

Warp, a partner product on the Claude Marketplace, addresses this with what it calls software factories. According to its listing, a team builds one by orchestrating specialized agents to automate engineering workflows, "from issue triage and implementation to code review and verification."

That range lines up with her backlog. Issue triage is the sorting of reports, implementation is writing the fix, code review is examining the change, and verification is confirming that it works. Warp's approach is to coordinate several specialized agents across these workflows, and Warp is the open platform on which such cloud factories are built and run.